**`created_by` and `principal` in Retrieve API Key**

`created_by` and `principal` are two nested objects in the example response of Retrieve API Key, the Anthropic Admin API endpoint that looks up one API key by ID using an Admin API key. `created_by` identifies the key's creator with an `id` and a `type` of `"user"`. `principal` has a different shape: its `type` is `"user_actor"` and the ID is under `user_id`.

```json
"created_by": {
  "id": "user_01WxYzAbCdEfGhJkMnPqRsTu",
  "type": "user"
},
"principal": {
  "type": "user_actor",
  "user_id": "user_01WxYzAbCdEfGhJkMnPqRsTu"
}
```